**The Console says "No limit set." What does that tell me?**

*I saw it under Monthly spend limit for our organization on Claude Models on Google Cloud (Anthropic managed).*

It means two things at once: your organization hasn't set its own value, and your usage tier has no monthly spend cap. If the tier did have a cap, **Monthly spend limit** would display that cap until you entered a value.

You can add a limit on the same Claude Console page, `platform.claude.com/spending/spend-limits`, which is where an organization sees its tier's cap and sets lower limits. Have an email address ready. A limit needs at least one recipient for spend limit emails, and the Claude Console asks for one if none has been added yet.